**Is `example.com:8080/admin` a valid host for a Claude Tag block entry?**

*Brand new to this. I copied that string out of my browser's address bar.*

It isn't, because a host in a Claude Tag domain entry can't have a scheme, port or path. The port belongs in `ports` and the path in `path_patterns`, which holds RE2 regular expressions:

```json
{
  "match": {"hosts": ["example.com"], "ports": [8080], "path_patterns": ["^/admin"]},
  "action": {"type": "block"}
}
```

The Claude Tag API (beta, Claude Enterprise organizations only) takes three host forms: an exact host like `example.com`, a subdomain wildcard like `*.example.com`, and `*`, which only an allow entry with no other host may use. It refuses a name with no dot, such as `localhost`, and a wildcard over a top-level domain, such as `*.com`.